`runc` is the standard container runtime, and self-hosted Claude Managed Agents can use it on Kubernetes as a fallback. Under `runc`, sandboxes run as ordinary containers. The option exists for clusters whose nodes can run neither gVisor nor Kata, the two sandboxed runtimes that separate agents' commands from the node's kernel. Anthropic recommends one of those two, so `runc` is the choice for nodes that support neither.